**I'm budgeting for next quarter. Is there an add-on fee for running our EDR sensor inside Claude Cowork?**

From Anthropic, there is no extra charge during the beta. The integration, which runs an endpoint detection and response (EDR) sensor in Claude Cowork's virtual machine on a user's computer, is in beta for Team and Enterprise plans, and the no-charge statement covers that beta period. The sensor is a separate matter: your EDR vendor may charge for it. Contact the vendor for pricing details before you settle the budget.